**Q: I assumed markdown files in `.claude/agents/` were the standard way to define subagents, so I was going to set up my Claude Agent SDK app that way. Is that the right call?**

Markdown files in `.claude/agents/` directories are a valid way to define subagents, the separate agent instances that a main agent spawns for focused subtasks. They are not the recommended approach for Claude Agent SDK applications, though. The recommendation is to define subagents programmatically, directly in your code, with the `agents` parameter in the `query()` options.

In Python that means `ClaudeAgentOptions(agents={...})` with an `AgentDefinition` for each name. In TypeScript it means an `agents` object inside `options`. A third route also exists, the built-in `general-purpose` subagent, which needs no definition, but for subagents you design yourself in an SDK app, start with `agents`.